**Retrieving a single plugin version in the Claude Plugins API**

In the Claude Plugins API, a Plugin and a Plugin Version are separate objects, each with its own kind of ID. The Get Plugin Version endpoint returns one version at a time:

`GET /v1/organizations/plugins/{plugin_id}/versions/{version}`

Two path parameters identify what comes back. `plugin_id` is the ID of the Plugin and begins with the prefix `plugin_`. `version` takes one of two forms: the ID of a specific Plugin Version, which begins with `pluginver_`, or the literal word `latest`, which resolves to the Plugin's newest version. A caller that already holds a version ID gets exactly that version, and a caller that knows only the Plugin can still reach its newest version.

The result is a `BetaPluginVersion` object. In the example response its `type` is `"plugin_version"`, and it carries `id`, `plugin_id`, `display_name`, `description`, `manifest_version`, `release_notes`, `reach` (shown with the value `"contained"`), `components`, `content_scan`, `created_at` and `created_by`.

Access depends on both the organization and the key. The Plugins API is offered to Claude Enterprise organizations only. Claude Platform (Claude Console) organizations cannot use it, and neither can organizations with HIPAA readiness enabled. Within an eligible organization, the endpoint accepts two kinds of credential:

- an Admin API key holding the `read:plugins` scope or the `read:org_audit` scope;
- a Compliance Access Key holding the `read:compliance_org_data` scope, which is accepted only while the Compliance API is enabled.